Tickets about failed Claude logins reach an operations manager at an architecture firm, and he has to decide whether to send his administrator after a global setting or after individual accounts.

For a Microsoft Entra ID SSO/SCIM email mismatch, where SCIM provisioning and single sign-on (SSO) give Claude different emails for the same person, the number of people affected points to the fix. If most or all provisioned people share the same format mismatch, the problem is systemic, and the fix belongs in the SCIM attribute mapping config. If only one or two people are affected, the administrator should check their user profiles directly in Entra.

Suppose that every provisioned architect appears under an employee ID while SSO sends a standard email: that is the systemic case. This scoping step applies to Claude Enterprise plans and Console organizations using SCIM provisioning, not Team plans.